**Comparison: four defenses in the Linear bridge and what each leaves open**

The Linear quickstart for Claude Managed Agents (`managed-agents/linear` in anthropics/claude-quickstarts) posts an agent's output into Linear issues. Before posting, it verifies `linear_route_sig`, an HMAC kept in the session's metadata and deleted after use. Three of the defenses below support that signature, and the fourth concerns the prompt.

| Problem | Defense |
|---|---|
| A signature is copied to another session | The Claude session ID is part of the signed text |
| The remote delete fails, or two idle events arrive for one session | An in-memory record of delivered sessions, plus a per-session lock taken right after verifying |
| Delivery keeps failing and the route stays live | An issued-at time in the signed text, with routes older than 24 hours refused |
| An instruction is injected through the issue | Tags such as `<linear_issue_description>`, and a system prompt that says tagged text is data |

Binding the signature to a session answers a specific weakness: whoever can forge metadata can read it too, so a signature over the route alone would be reusable elsewhere. The lock and the memory are needed because two idles for the same session carry different event ids.

The expiry has a cost. An agent run longer than 24 hours loses its reply unless `MAX_AGE_SECONDS` in `src/route-signature.ts` is raised.

Tagging is only a partial defense. The title, description and comments form the prompt, anyone with access to the Linear workspace can write them, and `src/agent.ts` wraps each one in its tag. The quickstart's skill.md states that this "lowers the odds that an injected instruction is followed. It does not remove them."